To make a math practice set cover the full span of a standard, Claude is instructed to list the standard's structural cases first and write problems second. At one end of the list is the case all students must clear (the baseline), and at the other is the case they most often get wrong (the structurally hardest). Each listed case then gets a numbered, required problem among `shared.p1`..`pN`, or serves as the exit ticket, and the problem's `teacher` facet names it. This procedure is defined in `references/math.md` of Anthropic's `k12-lesson-plan-creation` skill.